**What goes into the turn after an unstored reply**

When a fallback model writes a turn on a Claude API message thread (beta header `message-threads-2026-08-12`), the old thread can't carry the conversation forward. Resend everything from your own copy, with the fallback reply and your new message at the end, using:

```json
"thread": {"type": "create"}
```

Repeat the `stop_reason` check and the search for `fallback_message` in `usage.iterations` on the result, and continue from its `id` once no such entry shows up. The request must keep one more beta header: `server-side-fallback-2026-07-01`.